A platform engineer named Tomás notices that a shell command runs without a prompt when Claude Code starts from an editor extension. He never approved that command in company policy, and he wonders whether his blocked commands are bypassed too.

His fleet has `parentSettingsBehavior: "merge"` in managed settings, so the extension can supply parent settings, which are settings an app passes when it starts Claude Code. Claude Code filters them against an allowlist of restrictive keys, but some allowed keys can grant access. Without the `allowManaged*Only` locks, permission allow rules and sandbox allowlists from the host still apply.

His policy's deny and ask rules are safe either way, because Claude Code evaluates them before any allow rule. To block host-supplied allow rules, Tomás sets `allowManagedPermissionRulesOnly` to `true`. The sandbox allowlists have their own locks, `sandbox.network.allowManagedDomainsOnly` and `sandbox.filesystem.allowManagedReadPathsOnly`.